A support chatbot for a hotel chain was set up months ago to show replies as they arrive and to reuse its long fixed instructions between calls. Guests still wait, and the team assumes those two fixes are used up.

On the Claude API those features are streaming and caching, and having switched them on doesn't prove they work. The code or logs should confirm it before anyone looks for further levers. For caching, one direct check is whether cache reads are above zero. Time to first token, the delay before a response starts, includes reading whatever part of the prompt isn't cached, so a cache that is never read leaves that delay in place.

Asked `we already stream and cache, what's left?`, `/claude-api latency-optimize` makes this check first. It then lists the other changes that fit, one line each, ending with any paid lever, marked as costing more.